A sandboxed command in Claude Code that contacts a new host has its traffic routed through the sandbox proxy. With no network configuration, nothing is on a pre-allowed list, so the outcome for that host depends on the permission mode in use. To define which hosts, ports, and sockets such commands may reach, configure the `sandbox.network` object in settings.json, whose lists the proxy enforces.